A naming consultant working for a connected-devices maker asks which neighboring words are worth searching beyond the name itself. The `/ip-legal:clearance` trademark skill in Anthropic's claude-for-legal repository calls these adjacent families: category-conventional substitutes a reasonable competitor would consider when the direct mark is unavailable. Its illustration is `NEXUS HOME` for a smart-home hub, with at least four kinds:

- Category synonyms for NEXUS, such as `HUB`, `NEST`, `CORE`, `LINK`, `CONNECT` and `GATEWAY`.
- Assistant-style names in the same product category, such as `ALEXA`, `ECHO`, `SIRI` and `HOMEBASE`.
- Variants of a component word, here HOME / HOUSE / SMART, such as `SMART HOME`, `HOUSEHOLD`, `ABODE` and `CASA`.
- Phonetic twins on the root, such as `NEXIS`, `NEKSUS` and `NEXXUS`, depending on how the word sits in the market.

The skill has Claude present such families to the user for confirmation.